# Decision guide: where each request goes when a platform offers ZDR

A company that offers zero data retention (ZDR) to its customers (end customers) must divide traffic for the Claude models that its Platform Zero Data Retention terms cover.

**Whose request is it?**

- An eligible end customer's request uses a workspace with ZDR.
- A request from an end customer who isn't eligible uses a separate workspace with 30-day retention.
- When an eligible end customer serves Claude to customers of its own, ZDR is available only for its internal use. Its other requests take the 30-day route.
- Your own usage belongs in a third workspace, account, project or subscription.

**Which platform carries it?**

| Platform | Boundary for each group | Send to your Anthropic account team |
| --- | --- | --- |
| Claude API, Claude Platform on AWS, Claude Models on Google Cloud (Anthropic managed) | Workspace | |
| Amazon Bedrock | AWS account | Each group's account IDs |
| Claude Models on Google Cloud (Google managed) | Google Cloud project | Project numbers, with the group each serves |
| Microsoft Foundry | Azure subscription, with eligible customers in one that has Legacy ZDR | Each group's subscription IDs |

**Do you plan to adopt Enterprise Frontier Safeguards?** If so, place your own usage in a separate organization instead, so that you move traffic only once. A new organization might start without Legacy ZDR, so plan its setup with your account team before creating it.

**Is it a cloud platform?** Contact the account team before accepting the terms, since they might have to set up access first. Hold eligible traffic back from that platform, and don't count on ZDR there, until they confirm it's on. Amazon Bedrock might additionally require an opt-in at AWS after acceptance.